Before trying to push a central configuration to Claude Code from Anthropic's servers, an admin can run through a short checklist. Is `api.anthropic.com` reachable over the network? Does the admin hold the Owner or Primary Owner role, which is needed both to view the configuration and to edit it? Is the organization on Claude for Teams or Claude for Enterprise? Those three items are the prerequisites for server-managed settings.